**Why vague requests don't belong on an MCP server**

More consistent, higher-quality results come from instructions that have been carefully developed and tested. In practice that calls for two habits: replacing vague requests with detailed, specific directions, and testing the template thoroughly across a range of different inputs, such as several document ids. These habits are best practices for authors of MCP server prompts, the reusable instruction templates that a server returns to clients as messages for Claude.